A carpool-matching app should hold back riders whose address is unconfirmed, but its check for a `false` value has never fired once.

It never will. With signing in with Claude (a Beta Service), the ID token's `email_verified` claim is either `true` or absent, never `false`, and it needs the `email` scope. At sign-in, an absent claim counts as unverified. In JavaScript, on validated claims:

```js
const verified = claims.email_verified === true;
```

The claim is `true` when the person signed in to Claude in one of three ways: with Google, which reports the address as verified; with their organization's single sign-on (SSO), where the address is on one of the organization's verified domains; or with an emailed sign-in link or code that Anthropic sent to the address. An ID token from a refresh never includes the claim.